# Worked example: three repositories, three sharing outcomes

Priya's company is on a Team plan, and she uses Claude Code cloud sessions for three projects. She wants her colleague Marco, a member of the same claude.ai organization, to read each conversation. On Enterprise and Team plans, opening a shared cloud session requires access to each of its private repositories through the recipient's connected GitHub account.

**Project one is a private repository on github.com.** Priya shares the session as **Team**, but Marco can't open the link. His connected GitHub account has no read access to the repository. He connects an account that can read it, which is the fix for this case.

**Project two uses code that Priya uploaded.** She can't share this session at all. On Enterprise and Team plans, a cloud session that uses uploaded code can't be shared, because nothing can verify who is allowed to see that code. To show Marco work on it, she starts a new session from a repository that is on github.com and wasn't uploaded.

**Project three is hosted on GitLab.** A link that requires repository access won't open when the code sits on a Git host such as GitLab or Bitbucket, and the same holds when the code was uploaded. The fix lies with Priya, who has to share from a session whose repository is on github.com and wasn't uploaded.

Projects one and three can also happen on Max, Ultra, and Pro plans. There the **Require repository access to view your shared sessions** toggle is off by default, and turning it on makes shared cloud sessions require repository access.